**Q: Why do Claude Java samples import two client classes? Which of them should my field be declared as?**

Declare the field as `AnthropicClient`, which lives in `com.anthropic.client`. The second class, `AnthropicOkHttpClient` from `com.anthropic.client.okhttp`, is what you call to create the client. In the Anthropic Java SDK one names the variable's type and the other produces the object, so both imports appear together.

```java
import com.anthropic.client.AnthropicClient;
import com.anthropic.client.okhttp.AnthropicOkHttpClient;

AnthropicClient client = AnthropicOkHttpClient.fromEnv();
```

There are two ways to construct it. `AnthropicOkHttpClient.fromEnv()` is the short form and resolves credentials from the environment. `AnthropicOkHttpClient.builder()...build()` is the longer form, used when you have something to set, such as an explicit key with `.apiKey(...)` or a header with `.putHeader(...)`. Either way, you assign the result to an `AnthropicClient`.